**Q: Could someone show a full curl command for changing a vault credential's name and metadata with the Claude API? I'm unsure which headers to include.**

This request calls the beta Update a Credential endpoint, with `$VAULT_ID` as the vault's identifier and `$CREDENTIAL_ID` as the credential's:

```bash
curl https://api.anthropic.com/v1/vaults/$VAULT_ID/credentials/$CREDENTIAL_ID \
    -H 'Content-Type: application/json' \
    -H 'anthropic-version: 2026-10-21' \
    -H 'anthropic-beta: managed-agents-2026-04-01' \
    -H "Authorization: Bearer $ANTHROPIC_API_KEY" \
    -d '{
          "display_name": "Example credential",
          "metadata": {
            "environment": "production"
          }
        }'
```

The headers give the JSON content type, the API version `2026-10-21`, the beta `managed-agents-2026-04-01` and your API key as a bearer token. The body renames the credential and sets its `environment` metadata key to `production`. An optional `anthropic-workspace-id` header is accepted as well.